Has a session's sandbox drifted from the `policy.yaml` in the repository? The NVIDIA OpenShell demo for Claude Managed Agents in anthropics/claude-quickstarts answers this in three steps. It replaces the `SESSION_ID` and `ENVIRONMENT_ID` placeholders and saves the copy as `boundary.yaml`, writes the sandbox's current policy to `sandbox.yaml`, and asks whether the latter permits anything the former does not. Agent behavior is outside this check, which looks only at the two policies. The tool doing the comparison, installed with OpenShell, is `openshell-prover` (the variables hold the session ID, environment ID and sandbox name):

```sh
sed -e "s/SESSION_ID/$session/" -e "s/ENVIRONMENT_ID/$environment/" policy.yaml > boundary.yaml
openshell sandbox get "$sandbox" --policy-only > sandbox.yaml
openshell-prover check sandbox.yaml --boundary boundary.yaml
```